Puzzled by an empty search result, a developer at a craft brewery looks through Terraform's state, its saved record of what it manages, for the token that she gave her keg-tracking agent. The token is nowhere in the file, and she suspects that it never reached Claude Platform.

Its absence is by design. In the Anthropic Terraform provider, which is in beta, the secret arguments of `anthropic_beta_vault_credential`, such as `token_wo` and `secret_value_wo`, are write-only. A write-only argument is one whose value Terraform passes to the API and never keeps, either in state or in plans. She can't read the token back from the API either, since the API never returns secrets.

Two habits go with these arguments. She declares the variables that supply them with `ephemeral = true`, and she changes the companion `_wo_version` argument, such as `token_wo_version`, whenever she wants to send a new value.